Rain cancels a youth football league's weekend, and the scheduler halts the job that was rebooking pitches. Two leftovers remain in the queue: one request asking permission to email coaches, and one call to the league's own pitch-booking function. Neither should go ahead.

These are tool calls from the threads of a dynamic workflow run in Claude Managed Agents (beta). After a `user.interrupt` they might still wait on the client, and each one needs an answer. The way to cancel depends on the kind of call.

The email request is asking for confirmation, so the client denies it. The booking call is an allowed custom tool call, so the client sends a result with `is_error` set to `true` and a text in `content` that gives the reason, for example "Cancelled: fixtures postponed because of rain." Answering matters because a session `idle` with `requires_action` usually rejects a `user.message` with 400; async tools are the exception.